**Subagent failed with an API error in Claude Code. What now?**

Wait for the underlying problem to clear, then pick one of two options: ask Claude to retry the task, or ask it to resume the subagent. The order matters here, since both steps come after the API error has gone away, whether it was a usage limit, a repeated server error, or something similar.

Claude already knows about the failure, because a subagent (a specialized assistant that works in its own context window) reports back to Claude when its run ends on an API error. A plain request in the main conversation, such as asking Claude to try the task again, is what the retry takes.